Eval runs for a Claude-powered library catalog assistant take hours, so a developer is torn between two habits: packing a new tone rule, a tool rewrite and a format change into one run, or trying tiny safe tweaks one after another.

Eval hill-climbing avoids both. Each round tests one idea, meaning one hypothesis about why cases fail. The patch may touch several places: if the hypothesis is that the assistant confuses series titles with book titles, fixing the prompt and the search tool description together is still one idea. Bundling unrelated edits hides which part helped, or which part to revert.

The idea also has to be big enough to see. A change whose best-case gain sits inside the noise floor, the score's ordinary run-to-run variation, is kept or reverted largely by chance. A string of those spends full passes and teaches nothing.